**Copying a hostname from the browser address bar**

Addresses seen in a browser often begin with `www.`, and pasting that form into a web tool list gives narrower coverage than expected. Claude Managed Agents (beta header `managed-agents-2026-04-01`) handles the prefix like any other subdomain label, so the version of the site without it stays unmatched. Dropping the prefix fixes this: `example.com` matches both itself and `www.example.com`. Keeping both spellings in one list does not count as a duplicate. The behavior is the same in `allowed_domains` and `blocked_domains`, on `web_search` and on `web_fetch`.